**One file per resource: the recommended Managed Agents workflow**

Agents, environments, skills, memory stores, vaults and deployments for Managed Agents can live in a repo next to application code, one file or skill directory for each. The recommended flow is to edit those files and let Anthropic's `ant` CLI sync them to the Claude API, by hand or from CI. An outdated CLI is the thing to rule out first: versions before 2.18.0 can refuse to apply some agents and deployments.

```sh
ant --version   # needs 2.18.0 or later
```

The sync command itself is `ant apply`.